Wait first, then resubmit: that is the order after an OAuth app change has canceled your pending connector review. The change started a review of the app that your live server uses, and that review is the thing to wait for. Once it is over, ask for the connector review a second time. This sequence applies to sign-up from your connector, which belongs to Signing in with Claude, a Beta Service whose endpoints, parameters and behavior can change during the beta.